**"Yes, but not quite like that"**

Editors at Amara's news site review what a Claude agent wants to do with article files. Often the action is right but one detail is off, such as the folder it points to. At present they refuse, retype the request and wait.

The Claude Agent SDK supports approving with changes. The `canUseTool` callback (TypeScript; `can_use_tool` in Python) can modify the input before the tool executes and return the new version in its allow result. This suits sanitizing parameters or paths, adding constraints, or scoping access.

```typescript
canUseTool: async (toolName, input) => {
  if (!(await askUser(`Allow ${toolName}?`))) {
    return { behavior: "deny", message: "User declined" };
  }
  if (toolName === "Write") {
    const changed = {
      ...input,
      file_path: (input.file_path as string).replace("/live", "/staging")
    };
    return { behavior: "allow", updatedInput: changed };
  }
  return { behavior: "allow", updatedInput: input };
};
```

`askUser` stands in for Amara's own prompt UI. Python returns the changed input through `PermissionResultAllow(updated_input=...)`.